**Does running self-hosted Managed Agents change the ZDR picture, or is the answer "not eligible" across the board?**

Self-hosting matters in exactly one case. Claude Managed Agents, which is in beta, is not eligible for ZDR (zero data retention), and the single exception is self-hosted Managed Agents under Legacy ZDR. Both parts of that exception have to apply: self-hosted, and Legacy ZDR.

Keep in mind how sessions hold data. A Managed Agents session is a stateful resource, so its transcript is stored along with it and persists until you delete it. If you no longer want a transcript kept, deleting it is a step that you take yourself.